**Q: I'm new to this and would rather not click through menus. Can I just tell Claude to handle my scheduled tasks in the Claude Code desktop app?**

You can, as long as you're in a local Desktop session. There, Claude can list your scheduled tasks, create new ones, edit existing ones, and pause them when you ask in plain language. A couple of requests that work:

```
show me my scheduled tasks
```

```
pause my dependency-audit task
```

For other actions, such as deleting a task or revoking its saved tool approvals, use the task's detail page, which you open from **Scheduled** in the **Code** tab's sidebar (**Routines** if your app shows the earlier name).